**I assumed every Managed Agents event points at its tool call through `tool_use_id`. Is the field name uniform in the Rust SDK?**

It isn't. In the Claude Managed Agents beta, the name depends on the event:

| Event | Field with the tool call's ID |
|---|---|
| The call itself, such as `AgentCustomToolUse` | `id` (`call.id`) |
| `UserToolConfirmation`, the server's echo of your decision | `tool_use_id`, next to `result` |
| `UserCustomToolResult` | `custom_tool_use_id` |

All three identify the same call, so store a call under `call.id` and look it up with the field that the later event uses. With a `HashMap` named `approved` that holds the custom calls you allowed:

```rust
approved.insert(call.id.clone(), call);      // AgentCustomToolUse
approved.remove(&echo.tool_use_id);          // UserToolConfirmation
approved.remove(&result.custom_tool_use_id); // UserCustomToolResult
```